A freight-forwarding startup keeps an allowlist of model IDs in its config. Before turning on automatic removal of stale shipment lookups, an engineer wants to check each entry for support.

The feature is context editing, in beta under the header `context-management-2025-06-27`, and it supports these Claude models:

- Fable: `claude-fable-5-2`, `claude-fable-5-1`, `claude-fable-5`
- Mythos: `claude-mythos-5-2`, `claude-mythos-5-1`, `claude-mythos-5`, `claude-mythos-preview`
- Opus: `claude-opus-5-6`, `claude-opus-5-5`, `claude-opus-5`, `claude-opus-4-8`, `claude-opus-4-7`, `claude-opus-4-6`, `claude-opus-4-5-20251101`
- Sonnet: `claude-sonnet-5-6`, `claude-sonnet-5-5`, `claude-sonnet-5`, `claude-sonnet-4-6`
- Haiku: `claude-haiku-5-5`, `claude-haiku-4-5-20251001`

The startup's allowlist holds `claude-opus-4-8`, `claude-sonnet-5-5` and `claude-haiku-4-5-20251001`, and all three appear above. Since shipment lookups come back as tool results, the engineer enables tool result clearing, the `clear_tool_uses_20250919` strategy, which clears the oldest results once context passes the configured threshold.